**Confused. The usual advice is that the platform holds the EFS bucket, but our Anthropic contact said our customers will apply on their own. Which wins?**

The direct-application arrangement does. Anthropic generally recommends that a platform offering Enterprise Frontier Safeguards (EFS, in beta for customer traffic) hold the key and the bucket that receives safety data. Once Anthropic has told you that your customers apply directly, though, each customer holds their own bucket and key, so a platform-held pair isn't used for them. Your onboarding work changes too: you don't check those customers' eligibility, and you don't mark their user profiles as eligible. Follow the steps titled "Onboard a customer who applies to Anthropic" for these customers.